A `tool_reference` block in a tool result decides how the call must be answered on the Claude Messages API. Calls whose result has these blocks, as in custom tool search, can't be async, so a running result (`status: "running"`, which leaves a call open) isn't allowed for them. The application lets the tool finish first. It then sends a single final result, meaning a `tool_result` that ends the call, and that result holds only the `tool_reference` blocks. This applies on the models that support async tools, Claude Opus 4.8 and newer.